How do you know that a workspace's bucket selection has taken effect in Enterprise Frontier Safeguards, in beta on Claude Platform? Send requests with nothing sensitive in them and look for fresh objects under `slab/` or `safeguards-data/slab/`. This evidence counts only if no other workspace is already writing to the same bucket, since in that case new objects don't demonstrate your change. The bucket to inspect is the one chosen for the workspace under **Sealed Safety Data storage** in the Claude Console.